Single-region, symmetric, and with rotation turned on describes the encryption key to create when you build Enterprise Frontier Safeguards (beta) customer-owned storage on Amazon S3 with your own tooling. This KMS key goes in the same AWS account and region as the bucket. Take its policy from the Claude Console's CloudFormation template. Under that policy your account administers the key, and the daily S3 Inventory reports can be delivered because Amazon S3 is allowed, for this account and this bucket, to call `kms:GenerateDataKey`.